No single percentage describes what a prompt cache read costs on Claude. Reads are 2.5% of the base input price on Claude Fable 5.2, Claude Mythos 5.2, Claude Fable 5.1 and Claude Mythos 5.1, 5% on Claude Opus 5.6, Claude Opus 5.5, Claude Sonnet 5.6 and Claude Sonnet 5.5, and otherwise 10%. Batch API requests are 50% off. To see caching rates and batch discounts within the full list of prices, go to the Claude Platform Pricing page, https://platform.claude.com/docs/en/about-claude/pricing.